`client.beta.messages.create`, the ordinary beta create method in Anthropic's Python SDK, can drive a message thread without the SDK's thread helper. A message thread is a beta Messages API feature that keeps a conversation on the server briefly, so later requests carry only new messages. Every request needs `message-threads-2026-08-12` in `betas` and a `thread` field. With cURL, the same value goes in the `anthropic-beta` header. Your code then holds the history and replays it when the thread can't be continued.

```python
reply = client.beta.messages.create(
    model="claude-opus-5-6", max_tokens=16000,
    messages=[{"role": "user", "content": "Hi! I have a question about an order."}],
    thread={"type": "create"},
    betas=["message-threads-2026-08-12"],
)
```